**`requires_organization_key` vs `unavailable`: both sound like "couldn't get comments". How do they differ in the Compliance API Security posture schema?**

They differ in cause and in whether another attempt can help. Both are values of `comments_status`, the field that explains a `null` attestation `comment`.

`requires_organization_key` concerns where the API key was made. The key was not created in the organization being read, as with a parent-organization key, so every `comment` is `null`, and repeating the call changes nothing.

`unavailable` concerns one response: comments could not be read for it. A later request might succeed, though some causes persist until the customer acts.

The endpoint returns no comments, however, and sends only `not_enabled` or `not_permitted`, so these two values are defined in the schema without appearing in responses.